Key Message Pillars are numbered, named messages within the Messaging Framework of the Brand Voice plugin's guideline template; the plugin is Tribe AI's work for Claude Cowork. Each pillar lists its core idea in one sentence, the contexts in which to use it, and example phrasing as a quote. Two more fields are conditional: frequency in conversations, as a percentage, appears only if transcript data is available, and effectiveness, rated High, Medium or Low, appears only if outcome data is available.